Extensive public documentation, community contributions and openly available code come with being an open-source company, and Anthropic's case study on Grafana Labs says they help Claude understand Grafana's ecosystem deeply. Claude Sonnet 3.7 and Claude Haiku 3 were the main models in the company's Grafana Assistant. On the integration work itself, the verdict was that "Integration with Claude is easy due to the available docs and best practices," a statement by Grafana Labs Senior Product Manager Maurice Rochau.